Live previews in Claude Managed Agents, the incremental text events sent during generation, are thread-scoped. A connection previews only the thread that it is reading, and for the session-level stream that means the primary thread. Previews from a child thread go out on the child's own stream and are never cross-posted to the session-level one. The client should run one accumulator instance, the buffer that collects preview text, per connection.